**Bucket-to-organization tie in Enterprise Frontier Safeguards**

A bucket-to-organization tie forms when a customer-owned Amazon S3 bucket is first put to use under Enterprise Frontier Safeguards (EFS, in beta), and you should treat it as permanent. In the Claude Console, selecting the bucket for a workspace creates the tie with whichever Anthropic organization you're signed in to. In the Admin API, the first successful attach request creates it, binding the bucket, its name, its KMS key, and its IAM roles to the organization that owns the key or token. Confirm the organization before either action.